The QuickDesign skill's example multi-reference prompt for the image model `nano-banana-2` has three parts. It opens with an edit instruction that names the product and how it is held, then lists what stays unchanged from the avatar photo `@Image1`, and ends by asking for the product's details to be copied from the product photos `@Image2` and `@Image3`:

```
Edit @Image1: add a beige low-top sneaker matching @Image2 / @Image3 exactly
in her right hand, held at chest level with the side profile facing the lens.
Keep her face, hair, outfit, jewelry, the room, and the lighting unchanged
from @Image1. Replicate the sneaker's stitching pattern, suede toe, and
gum sole pixel-faithfully from @Image2 and @Image3 — do not invent details.
```